An intact, unedited cursor can still be refused when reading local session messages from the Claude Platform Compliance API. That happens if the request targets a different session than the one the cursor came from, or asks for a different sort order. The reply is status 400 with `The page parameter is not a valid cursor for this request.` The reason is that `GET /v1/compliance/apps/sessions/local/{session_id}/messages` ties every `page` cursor to its session and its `order` value.